**`list_tools` and `call_tool`**

`list_tools` and `call_tool` are the two essential functions of the custom Python MCP client in the Claude Academy course on Claude with Google Cloud's Vertex AI. `list_tools` gets all the tools available from the Model Context Protocol (MCP) server. `call_tool` executes one specific tool on that server. The application's command-line (CLI) code relies on both in its interactions with Claude, since the client is what exposes the server's functionality to the codebase.